**"Reference: Custom Tool Loop": compatible, with one condition**

"Reference: Custom Tool Loop" is sample code in the Python and TypeScript READMEs for serving custom tools in Claude Managed Agents. It works with sessions that have async tools. It does not, however, remember which calls it started or what they returned. That is acceptable only when the tools are safe to repeat. For any other tool, the developer adds a record in storage that outlives the client, holding each call's event ID before the call starts and its result before the result is sent.